**Custodians in the portfolio-rebalance-review skill**

The portfolio-rebalance-review skill, part of Anthropic's Claude for Financial Advisors plugin, describes a custodian as a system that knows accounts and their owners but has no notion of households. Because of that gap, the skill instructs Claude to locate the household's accounts first, following the plugin's rule file `partials/rules/account-only-systems.md`, and only then pull anything else. Two presentation rules come with custodian data. Every figure is shown with its as-of date, and every household total carries a note beside it saying that it covers the custodian's accounts only.